The Synapse.org connector reaches Claude Code by way of a Claude account. A user begins by connecting Synapse.org in Claude. Next, they sign in to Claude Code with that same Claude account, and if a different account is active, this command switches it:

```
/login
```

The last part of setup is restarting Claude Code.